`read:compliance_user_data` is a Compliance Access Key scope for Claude's Compliance API. It grants read access to user chats, messages, files, projects, session metadata and transcripts, organization users, user preferences, and group members. Paired with `read:compliance_org_data`, it also shows who made an attestation in an organization's Security posture (the current results of most of its security controls). That identity is a user ID, and it appears where the endpoint returns it.